A Go developer at a tutoring startup already assigns an identifier to every chat between a student and the tutor. He keeps a lookup table that maps those identifiers to the IDs appearing in his traces, and he'd like to search traces directly with his own value.

The Anthropic SDK has an option for this. In a Claude Managed Agents session, the OpenTelemetry attribute `gen_ai.conversation.id` normally holds the ID of the session thread that a span belongs to. Setting the SDK's conversation ID option replaces that thread ID with the application's own conversation ID. In Go the option is `option.WithOpenTelemetryConversationID()`. The general name is `conversation_id`; TypeScript, Java and PHP spell it `conversationId`, and C# spells it `ConversationId`. The option also fills in the attribute on SDK spans that have no thread, where it would otherwise be absent.